# The three tiers of Renewal Watcher compared

Renewal Watcher, the contract-deadline template for Claude Managed Agents in anthropics/claude-for-legal, splits its work into three isolated tiers. The reason is that contract text, counterparty messages and comments in the CLM (contract lifecycle management system) count as untrusted input.

| Tier | Touches untrusted documents? | Tools | Connectors |
|---|---|---|---|
| `repo-reader` | Yes | `Read`, `Grep` only | ironclad, gdrive (read-only); imanage off by default |
| `deadline-calculator` / orchestrator | No | `Read`, `Grep`, `Glob`, `Agent` | None |
| `alert-writer` (Write-holder) | No | `Read`, `Write`, `Edit` | None |

The tiers also differ in what they produce. From `repo-reader` comes JSON that is capped in length and validated against a schema. The `deadline-calculator` is pure computation over that JSON plus the playbook configuration on disk, with no MCP (Model Context Protocol) access and no web access. The `alert-writer` produces `./out/renewal-alerts-<YYYY-MM-DD>.md` and emits a `handoff_request` for Slack delivery.

Escalation shows how the last two tiers divide a job. The `deadline-calculator` reads the playbook's escalation matrix to decide whether to set `escalation_needed: true` and whom to route to, while `alert-writer` loads the `escalation-flagger` skill for formatting. The template's README says to confirm, before enabling scheduled runs, that the matrix reflects current approval authority: who signs off on letting an auto-renewal lapse, for example, or on a renegotiation above a dollar threshold.

No tier makes the escalation judgment. The README describes the matrix as "a router, not a reviewer." A flagged playbook deviation may be acceptable in context, and an unflagged term may still need attention. The agent recommends an action, and a lawyer decides whether to cancel, renegotiate or let a renewal run.